**Q: Our Claude Approvals check failed with "Results are older than the policy allows". What causes that?**

That title comes from `max_age`, a field in a rule's `verdict` map in `.claude/approvals.yml`. It sets how long an evaluation's results count. Once that time has passed, the **Claude Approvals** check fails with the title you saw.

The value is a whole number followed by a unit: `s`, `m`, `h`, or `d`. The allowed range runs from `1m` to `83d`, so `30s` is too short and `90d` is too long. This rule lets results count for seven days:

```yaml
  - purpose: "Every change takes one person."
    paths: ["src/**"]
    verdict: { claude: comments, seats: 1, max_age: 7d }
```